Westlaw Deep Research is available in Anthropic's Claude for Legal repository through a partner plugin from Thomson Reuters, which reaches it via the CoCounsel Legal MCP, a Model Context Protocol connection. The plugin is named `cocounsel-legal`. Because it is partner-built, it does not sit among the top-level plugin directories; it lives in `external_plugins/`, the folder for plugins that their vendors maintain.